**A service account is still in the default workspace after `terraform destroy`**

Seeing a service account remain in the default workspace with the role `workspace_user` after a destroy is expected with the Anthropic Terraform provider. A role reset is all that destroying `anthropic_workspace_service_account` does in the default workspace. In any other workspace, the same operation takes the service account out. For people, the matching resource is `anthropic_workspace_member`, and destroying it takes the user out of the workspace.